**Q: I'm nervous about letting Claude Code delete plugins. Can I see what a prune would remove before it touches anything?**

Yes, pass `--dry-run`:

```bash
claude plugin prune --dry-run
```

`claude plugin prune` targets orphaned dependencies, which are auto-installed plugins that no installed plugin needs anymore. With `--dry-run`, Claude Code lists those orphaned dependencies, leaves them in place, and ends the output with `(dry run — nothing removed)`.

If there are no orphans, you see a line that starts with `Nothing to prune` instead of a list. Once the preview looks right, run the command again without `--dry-run` and confirm at the prompt, or pass `-y` to skip the confirmation.